**Q: Zoom OAuth is throwing 4700, 4702, 4704, 4706 and sometimes 4717 across my test apps. What does each one mean?**

The Zoom plugin's zoom-oauth skill lists all of these. Error 4700 is "Token cannot be empty", so check that the Authorization header carries a valid token. Errors 4702 and 4704 both mean "Invalid client", and the fix is to verify the Client ID and Client Secret. Error 4706 says "Client ID or secret missing", which you solve by adding the credentials to the header or the request params. Error 4717 is different in kind: "App has been disabled". For that one, the skill's solution is to contact Zoom support.